A solo founder codes in the morning, researches competitors at lunch and plans features in the afternoon. Each switch to a separate Claude window costs her concentration. Quick entry in Claude Desktop on Mac is designed for getting Claude's help without breaking flow, and it covers each part of her day.

For code review and debugging, she double-taps Option (the default shortcut, once enabled) and shares an error message or an application window. For a quick answer, she types a question without switching away from her task. While browsing for research or writing, she captures a screenshot and asks about it in context. For brainstorming, she enables the optional voice shortcut and dictates hands-free while thinking or moving around.

Quick entry works on all Claude plans with macOS 12 or later and Claude Desktop running. Dictation needs macOS 14 or later.